Three areas of company information, namely Training, Operations, and Performance, are the scope of one Claude marketplace plugin whose stated aim is answers grounded in how the company actually works. That aim is the listing's own claim. The same listing says that a user's access follows the permissions that the user holds in the connected product. The product, and the plugin that links it to Claude, is Trainual.